Repository access in Claude Tag has to reach the Slack channel where the request is made, either directly or through inheritance or a bundle that applies there. Without that grant, a session involving the repository fails to start. An admin confirms the gap in the channel's **Claude's access** table, adds the grant, and retests in a fresh thread; the GitHub App installation must also cover a github.com repository. Claude reports this failure with a message naming the repository and saying it isn't available or isn't configured.